**Briefing: How marketing-monday Turns Numbers Into Actions**

The marketing-monday skill in Anthropic's Small Business plugin produces a one-page weekly growth brief. Three of its rules govern how evidence is reported, connected, and turned into recommendations.

**Claims stay with their owners.** TikTok Ads data enters through `growth-pulse`, the skill that assesses whether the growth engine is working. Last week's spend, results, and cost per result sit beside the sales trend. The brief presents them as what the platform itself claims, next to the CRM's lead count, and never blends the two.

**Signals are read against each other.** The skill names four connections that it says usually matter:

- When sentiment slides while revenue holds, that is the early warning that shows up in revenue two months out.
- A competitor's price move against a product whose margin is already thin is "a decision, not a note."
- A falling win rate with strong lead volume, together with review complaints about response time, is "one story told twice."
- A growing list of customers who have gone quiet, alongside a new competitor location, is "churn with a named cause."

**Actions are limited and justified.** The brief ends with exactly three actions, ordered by size of impact and not by ease. Each one needs what to do, the number from the brief that justifies it, and a rough estimate of its worth. One exception applies: if nothing needs to change, Claude is told to say so. The skill's stated reason is that a brief that manufactures three actions every week trains the owner to ignore all of them.